For some agent tasks on the Claude API, a wrong result is a bigger problem than a larger bill. In that situation the developer should tilt the thoroughness versus token efficiency trade-off toward thoroughness. The effort parameter, `output_config: {effort: ...}`, makes that adjustment where the model supports it, and the value meant for putting correctness ahead of cost is `max`.